A freelance developer named Tomasz is choosing a library for a client's Model Context Protocol (MCP) project. The design depends on two optional protocol capabilities, sampling and elicitation, and he fears finding halfway through that the library skipped them.

An SDK's tier in the MCP SDK tier system answers this. Tier 1 SDKs are fully supported and implement every non-experimental feature, and that includes optional capabilities such as sampling and elicitation. Tier 2 SDKs are actively maintained but still working toward full specification support. Tier 3 SDKs are experimental, partially implemented or specialized.

Tomasz checks the MCP SDKs page, which shows each SDK's current tier. A Tier 1 SDK is expected to have both capabilities, while with Tier 2 or Tier 3 he would confirm each one himself before committing.